**Claude gave me two pairing codes. Is that a glitch?**

*I'm an org admin on Slack Enterprise Grid, setting up Claude Tag. I sent `@Claude connect` and the reply had two different codes in it. I expected one.*

Two codes is the normal reply for a Grid org admin on Enterprise Grid. You can tell them apart by prefix:

- The code starting with `workspace_` is the workspace code.
- The code starting with `enterprise_` is the Grid-wide code.

Claude Tag pairing codes are single-use and expire 15 minutes after Claude posts them, so paste yours on the setup page promptly. If the console calls it invalid, expired, or already used, send `@Claude connect` again for fresh codes.